**Q: Claude asked for three tool calls in one response and one failed my validation. How should the history look before my Python loop calls the Claude API again?**

Append two messages. The assistant turn comes first, carrying `response.content`. A single user turn follows with all three results, including an error result for the call that failed.

```python
messages.append({"role": "assistant", "content": response.content})
messages.append({"role": "user", "content": tool_results})
```

`tool_results` is a list with one `tool_result` for every `tool_use` block. Each entry's `tool_use_id` equals that block's `id`:

```python
{"type": "tool_result", "tool_use_id": block.id, "content": output}
{"type": "tool_result", "tool_use_id": block.id, "is_error": True, "content": error_text}
```

The first shape reports success and the second reports failure. `output` and `error_text` are values your code supplies.